# On-call runbook: sessions with workflow runs

This runbook is for operators of Claude Managed Agents (beta) sessions whose agent uses the `multiagent_20261001` type (unavailable on Amazon Bedrock). A workflow run is the background execution of an agent-written program that runs many agents.

## Where to look

Begin with the session's event stream, which is where run events arrive. To inspect one participant, move to session threads: each agent in a run works in a thread that can be listed, read and streamed, and each thread has a separate event stream. Across a multiagent session, threads can also be interrupted or archived, and tool permissions can be handled across them.

## A run has stopped progressing

Compare the session's spend with its budget. The session budget is a cap that counts runs, and runs pause when the session reaches it. Confirm the unit: amounts are in cents, so `"500"` allows $5.

To continue, raise or remove the budget. Runs paused by the budget then resume. A run that an interrupt also paused does not resume from the budget change.

## Someone asks to cap a live session

If the session was created without a budget, one can't be added. Create a new session and set the budget at creation.

## A new session returns a 400 error

One cause is a custom tool whose name begins with the reserved prefix `ant__`. Inspect the session's agent and every agent in the `predefined_agents` lists under `subagents` and `workflows`. An update to an agent holding such a tool also fails with a 400 error until it sends `tools` without that name. When dynamic workflows are being turned on, rename or remove the tool in that same update.